**I requeue the job whenever I catch `APIStatusError` from Claude. A reviewer called that too blunt. Are they right?**

They are. In the Anthropic Python SDK, `anthropic.APIStatusError` carries `e.status_code` and `e.message`, and the status code tells you which kind of failure you have. A value of 500 or above is a server error, which is the case to retry later. Any other status should be reported as an API error through `e.message`. Place this handler after the more specific exceptions, such as `anthropic.RateLimitError`:

```python
import anthropic

client = anthropic.Anthropic()

try:
    response = client.messages.create(
        model="claude-opus-5-6",
        max_tokens=1024,
        messages=[{"role": "user", "content": "Hello"}],
    )
except anthropic.RateLimitError:
    print("Rate limited")
except anthropic.APIStatusError as e:
    if e.status_code >= 500:
        print(f"Server error ({e.status_code}). Retry later.")
    else:
        print(f"API error: {e.message}")
```

Your requeue call belongs in the `>= 500` branch.